**Comparison: how the Send plugin positions itself against other tools**

The Claude marketplace listing for Send, a plugin that publishes HTML created in Claude as a sharable link, mentions many other products. They fall into two groups: those Send claims to replace and those it claims to work with.

| Products | Relationship claimed by Send's listing |
|---|---|
| Artifacts, Gamma | Send is an alternative, with zero Claude branding |
| Lovable, Bolt, v0 | Send is an alternative for building prototypes and widgets |
| Netlify, Vercel, S3 | The user does not have to manage hosting on them |
| Slack, HubSpot, Clay, Apollo, Salesforce, Attio, CRM | Destinations for captured leads, exported via webhook |

The first three rows describe substitution. In place of those products, the listing says, a user can craft docs, slides, proposals, presentations, visuals, explainers and diagrams, and bring PowerPoint (PPT) and PDF artifacts to life. It also lists sales pitch decks, website development and supporting code for web applications.

The last row describes cooperation. Send captures leads, meaning details of potential customers, and a webhook, an automated message sent from one web service to another, carries them to a messaging, sales or customer relationship management (CRM) tool. Slack, HubSpot, Clay, Apollo, Salesforce and Attio are the named destinations, with "CRM" given as a general entry.

Every relationship in the table is Send's own statement in its listing.